A hierarchy of capabilities can be built for an agent without a monolithic implementation when one packaged capability is able to invoke another. Picture a three-level chain: a specialized extraction skill is used by a document analysis skill, which was itself called by a compliance skill. Anthropic offers that chain in "Building effective AI agents" to show the composability of Agent Skills, modular packages of knowledge, workflows and tool integrations that can cooperate on complex tasks.